The `enrollment_url` endpoint is what Claude Platform on AWS uses for Verification Portal enrollment links, replacing `POST /v1/user_profiles/{id}/action_urls`. Send it with a beta header and without a request body:

```
POST /v1/user_profiles/{id}/enrollment_url
anthropic-beta: user-profiles-2026-08-18
```

The response includes `url`, the link for the end customer, and `expires_at`, the time it stops working. These are the same two fields the `action_urls` endpoint returns.